**Two of our deploy scripts edit the same Claude Managed Agents agent, and I'd like one to fail if the other got there first. I also assumed `version` was mandatory on updates. Is it?**

The `version` field is optional on UpdateAgent (`POST /v1/agents/{agent_id}`) in Claude Managed Agents (beta), and whether you send it determines how conflicts are handled.

Supplying `version`, with a value of 1 or higher, gives you optimistic concurrency: the update is checked against that version, and a mismatch returns HTTP 409. Your scripts need this mode, since the 409 tells the slower one that the agent isn't at the version it expected.

Omitting `version` makes the update unconditional. The last write wins, so two scripts that both leave it out can overwrite each other without a version conflict being reported.